Delegation is one of the 4Ds (with Description, Discernment and Diligence) taught in Claude Academy's AI Fluency for Students course. In a learning context it has two parts. The student maintains problem awareness, which here means keeping in view what they are trying to learn, and the student chooses AI systems that are designed for education.